**How do I get vault credentials out of the database on a self-hosted Claude Managed Agents server?**

Configure a secret manager. Vault credentials stay in the database as long as `secret_store.type` (`CMA_SECRET_STORE__TYPE`) is unset. It accepts four values: `aws_secrets_manager`, `gcp_secret_manager`, `azure_key_vault`, and `hashicorp_vault`.

Setting a type makes `secret_store.prefix` (`CMA_SECRET_STORE__PREFIX`) required. The prefix is the start of the name of every secret that the server creates, and its permitted last character depends on the store. An AWS example, where the prefix ends with `/` and the Region is also required:

```yaml
secret_store:
  type: aws_secrets_manager
  prefix: agents/
  region: us-east-1
```

Restart the servers after editing the settings file, and confirm that they started.